**Q: Claude DM'd me back in Slack with "Your Claude account is connected, but it doesn't have access in this organization yet." Should I disconnect my account and link it again?**

The connection isn't the problem, as the message itself says your account is connected. Claude Tag sends this reply when your account has no seat that qualifies for one-to-one DMs: one that includes Claude Code or, on the Enterprise plan, Cowork access on a **Standard** seat or a usage-based **Chat** seat. Ask a Claude admin to assign you a qualifying seat on the **Members** page at `claude.ai/admin-settings/members`. After that, mention Claude in the same DM thread. A normal reply in place of this message shows that the fix worked.